`BetaManagedAgentsBedrockInputEvent` is the element type of the `data` array that the beta Send Events endpoint (POST `/anthropic/v1/sessions/{session_id}/events`) returns for Claude Managed Agents sessions on Amazon Bedrock. Each element is one of six event types:

- `BetaManagedAgentsBedrockUserMessageEvent`
- `BetaManagedAgentsBedrockUserInterruptEvent`
- `BetaManagedAgentsBedrockUserToolConfirmationEvent`
- `BetaManagedAgentsBedrockUserCustomToolResultEvent`
- `BetaManagedAgentsBedrockSystemMessageEvent`
- `BetaManagedAgentsBedrockUserMCPElicitationResponseEvent`

Together, the elements describe the events that were successfully sent to the session.